A backend developer at a travel company wrote one helper that adds `group_by[]=product` to every Claude organization analytics request. It works for plugins and artifacts, but the request for chat projects is refused.

The product dimension is not uniform across these Claude API endpoints. `/apps/chat/projects` does not support it at all, and it rejects a `product` entry in either `group_by[]` or `filter[]`. The helper has to skip that parameter there.

On `/artifacts`, the dimension works, with four possible values: `chat`, `claude_code`, `cowork` and `chat_cowork_unified` (Chat and Cowork unified, Cowork's features inside claude.ai chat). Those are the surfaces that create artifacts, so `office_agent` never appears in artifact rows. He replaces the blanket rule with a per-endpoint setting that records whether `product` is allowed and which values to expect.